Two people at a small agency share a workstation, and one of them sits down unsure whose account is active or when it runs out. Later that afternoon she wants to point the tool at a server running on her own machine.

The QuickDesign CLI (`@quickdesign/cli`) covers both jobs with its auth commands. `quickdesign whoami` shows the active user, the token's expiry and a live ping. If the account is the wrong one, `quickdesign logout` deletes the stored token. The config file is inspected or changed with `quickdesign auth config`, which has four subcommands: `show`, `get`, `set` and `path`.

```bash
quickdesign whoami
quickdesign logout
quickdesign auth config show
quickdesign auth config set baseUrl http://localhost:3001   # local dev
```

The last line sets `baseUrl` to `http://localhost:3001`, the example given for local development.